**"Claude's approval still stands; dismiss it"**

**Claude's approval still stands; dismiss it** is a title that the **Claude Approvals** check shows when GitHub didn't let Approvals dismiss Claude's review on a pull request. Approvals is then waiting for a person. Dismiss Claude's review yourself, or ask someone who may dismiss reviews on the branch to do it. Outside observe mode, GitHub lists the check as pending and marks it **Action required**.